Aiko, a technical writer who edits a docs repository, follows a colleague's advice to choose which instruction files load. She opens the settings panel and can't find the option, and Claude ignores the repository's shared agent file.

In some sessions Claude Code reads `CLAUDE.md` files only, and **Project instructions** doesn't appear in `/config`. This happens in three cases:

* Claude Code is older than v2.1.277.
* The built-in plugin that reads `AGENTS.md` was disabled with `/plugin`.
* In some cases, it is the first session after an upgrade from v2.1.276 or earlier. Claude reads `AGENTS.md` from the next session on.

If Aiko has just upgraded, starting a new session may be enough. To give Claude the file in any of these sessions, she creates a `CLAUDE.md` next to `AGENTS.md` that imports it:

```markdown
@AGENTS.md
```